**A prefix that shows up twice**

Yuki looks after her company's internal Claude Code tooling. A few engineers report that one plugin's command shows the plugin name twice, while on her own machine it looks normal. The skill's `SKILL.md` header reads:

```yaml
---
name: my-plugin:fancy
---
```

The difference comes from the Claude Code version. A plugin skill's command is the plugin prefix followed by the frontmatter `name`. On v2.1.246 or later, Claude Code doesn't add the prefix again when `name` already starts with the plugin's own prefix, so this skill is `/my-plugin:fancy`. From v2.1.216 through v2.1.245, Claude Code doubled the prefix in that case.

Yuki has two fixes. The affected engineers can update to v2.1.246 or later, or she can change the line to `name: fancy`, which yields `/my-plugin:fancy` without carrying the prefix itself.